**Q: We use Claude through both AWS and Google Cloud. Does either let me choose where workspace data sits at rest?**

The setting for that is workspace geo, which governs data stored at rest and endpoint processing such as code execution. It isn't configurable on either of these platforms:

- **Claude Platform on AWS:** Claude Managed Agents sessions run with an effective workspace geo of `"us"`, currently the only available value.
- **Claude Models on Google Cloud (Anthropic managed):** every workspace uses `"us"`, and the **Workspace geo** field doesn't appear in the Claude Console.

Where inference runs is an independent setting. Both platforms accept the `inference_geo` request parameter, with `"us"` or `"global"`, on Claude 4.6 and later models.